**`other_provider` and `wider_list_in_force`**

`other_provider` and `wider_list_in_force` are results that Claude Desktop writes for a Linux or macOS SSH host at the end of the `main.log` line `[SSH] Whether conversations on <host> may be resumed here:` (worded differently before version 18.19841.0). `other_provider` means that Claude Code on the host, started through the launcher if there is one, names a provider other than Amazon Bedrock. `wider_list_in_force` means that the `allowedProviders` list in the host's managed settings holds more than `bedrock` and `mantle`.